After the 400 error `` `compaction` cannot be used with a running or late `tool_result` `` in the Claude Messages API, the first step is to leave the `compaction` parameter out. Next, search `messages` for a `compaction` block that compaction on demand returned. With no such block, switch to compaction at a token threshold, a `context_management` edit that works with async tools. With such a block, the threshold method is rejected, so turn the async calls into ordinary calls in order to use the `compaction` parameter again.